Text produced by a real tool, for instance what a test suite reports, counts as untrusted when it is passed to Claude. This matters once a stand-in that returns a fixed string is swapped for a real test run in an async tool loop, the Messages API code that executes slow tools in the background. Before such output becomes the content of a tool result, the loop should escape its angle brackets.